Is `claude-opus-5-6` covered? It is, and so are its Claude Opus siblings `claude-opus-5-5` and `claude-opus-5`. Claude Sonnet is represented by `claude-sonnet-5-6` and `claude-sonnet-5-5`, while `claude-haiku-5-5` is the only Claude Haiku entry. These are the Opus, Sonnet and Haiku models that Anthropic lists as supported for its pattern of retrying refused batch requests on another model.